Staff at a call center use laptops with small drives, and several have asked why Claude warns them about space. Their endpoint administrator searches the configuration keys of Claude Desktop on third-party (3P) for a way to switch the warning off.

No such key exists. The app shows the **Low disk space** notice when the disk that holds its application-data directory has less than 10 GB free. The notice has a **Manage storage** button that opens the **Storage** window, where users see how much disk space Claude uses and can free up space that their own sessions take, except for pinned sessions. An administrator can't hide the **Storage** window or the **Low disk space** notice with a configuration key.

The administrator instead tells staff what triggers the notice and that deletions made in the **Storage** window can't be undone.